**I'm new to this and saw Rubrik Code Guardian on the Claude Marketplace. What does Claude actually do in it, and does it matter where my team keeps its code?**

According to its Claude Marketplace listing, Rubrik Code Guardian uses Claude to review a secure copy of your repositories and to trace how weaknesses connect, the way an attacker would. Where the code lives does matter, in that the listing names two repository platforms: GitHub and Azure DevOps. The listing also says that everything in the review is grounded in your own code, architecture and security context. Claude's part in this AI code security service is therefore the review of the copied code and the tracing of links between weaknesses.